Two developers of a recipe app have been arguing in a thread about "B2", a bug that an automated review reported. Noor is about to push again and worries that the labels will shuffle and confuse the discussion.

The pull request review crew from anthropics/claude-quickstarts keeps earlier findings' names on later pushes, proven or not. New findings go on from the last number, so B2 stays B2 and the next one is B3. The crew's bug hunting agent is told what is already filed, so it looks for new bugs.

The names also survive a merge into the branch. A force push needs more care: the names stay when an earlier commit that the crew marked as reviewed is still in the pull request. If Noor rewrites every marked commit, the names are lost and the crew starts over.